The Zoom plugin's Meeting SDK iOS Guide, found in the anthropics/knowledge-work-plugins repository, recommends building an iOS Meeting SDK integration in stages. Its first step reads "Achieve stable default UI join path first." Its second reads "Add host-start and advanced features after baseline is stable." The baseline is the join path on the default UI, and starting a meeting as host, along with advanced features, waits until that baseline is stable.